The variable `TASK_SPECIFIC_INSTRUCTIONS` holds the finished task prompt for Eva, the insurance chatbot in Anthropic's Python customer support example for the Claude API. It is produced by one `join` call over five string constants, with a single space as the separator:

```python
TASK_SPECIFIC_INSTRUCTIONS = " ".join(
    [
        STATIC_GREETINGS_AND_GENERAL,
        STATIC_CAR_INSURANCE,
        STATIC_ELECTRIC_CAR_INSURANCE,
        EXAMPLES,
        ADDITIONAL_GUARDRAILS,
    ]
)
```

The first three constants carry company and product facts, the fourth carries sample conversations, and the fifth carries conduct rules. `IDENTITY`, the system prompt string that gives the assistant its name and role, is absent from the list.